Batch processing on the Claude Platform runs jobs that don't need an immediate answer at half price. Its discounts stack with prompt caching, the feature that stores content reused across requests. Anthropic recommends moving anything that can wait to batch, and offers the example of an e-commerce company classifying its catalog overnight.